**Q: SEP-2106 is "backward compatible," so my MCP server can return a bare array or use `oneOf` and every client will cope, right?**

No. Under SEP-2106, the Model Context Protocol (MCP) proposal created on 2026-01-06, a new (post-SEP) server is compatible with an old (pre-SEP) client only when it returns object-typed `structuredContent`, the field that carries a tool's machine-readable result.

Two things can go wrong with clients written against the previous format. They may reject `structuredContent` that is an array such as `[1, 2, 3]` or a primitive such as `42`. They may also fail to validate an `inputSchema` that contains keywords beyond `type`, `properties` and `required`, which includes composition keywords like `oneOf`, `anyOf` and `allOf`. A server that uses either freedom cannot assume an old client will accept it.